"How do I hear about people starting companies before they announce anything?" An angel investor keeps asking this after learning about deals too late. He would also like to know which businesses are expanding quickly and where other backers are starting to look.

The Specter plugin for Claude addresses those three wishes, according to Specter's marketplace listing. It says the plugin helps users "Spot founders building in stealth, fast-growing companies, and emerging investor interest." Specter attributes its research to its proprietary data and live signals, which users reach directly in Claude. In practice, the investor would describe his target in plain English, for example founders working in stealth or companies growing fast. For investor interest, the plugin's tool list includes get_investor_interest_signals and get_company_investor_interest_signals.